The Anthropic Python SDK's basic web fetch request has three notable parts: the model, a user message containing the URL, and a `web_fetch_20250910` tool entry. Web fetch is a server tool, so the API retrieves the page during the request.

```python
import anthropic

client = anthropic.Anthropic()

response = client.messages.create(
    model="claude-opus-5-6",
    max_tokens=4096,
    messages=[
        {
            "role": "user",
            "content": "Please analyze the content at https://example.com/article",
        }
    ],
    tools=[{"type": "web_fetch_20250910", "name": "web_fetch", "max_uses": 5}],
)
print(response)
```

Here `max_uses` holds `claude-opus-5-6` to five fetches in the turn.